**How to Plan the Context for a Claude API Application**

Planning starts with what a model must see to answer well and how that material reaches it.

**Step 1: List what has to be in view.** The context window is the text a language model can reference while generating. Write down the expected prompt length and how long conversations will run. A larger window supports longer and more complex prompts, while a smaller one might restrict long inputs or weaken coherence over many turns.

**Step 2: Decide what to fetch per query.** With retrieval augmented generation (RAG), relevant information is first pulled from an external knowledge base or set of documents, based on the input prompt. It then enters the context window with the original query, and the model uses it to guide its output. This happens at runtime, when the query is sent.

**Step 3: Pick a standard way to reach sources and tools.** Model Context Protocol (MCP) is an open protocol that standardizes how applications provide context to large language models. Much as USB-C gives devices a common port, MCP gives AI models a unified connection to varied tools and data sources. It lets them access external resources in a standardized way and hold consistent context from one interaction to the next.

**Step 4: Check whether you can skip writing a client.** The MCP connector, available in beta, lets Claude API users reach MCP servers straight from the Messages API. Building an MCP client is unnecessary on this route, and tool calling is among the supported features.